**User edits as a prompt to improve a legal template**

So that a legal team's templates get better with use, an edit to a generated reply is treated as an occasion to revisit the template behind it. If a user changes a response that Claude built from a template, Claude is to propose an update to that template. This view of templates as living documents belongs to the `/legal-response` skill in Anthropic's Legal Productivity Plugin, published in the GitHub repository anthropics/knowledge-work-plugins.